A developer writing a meeting-notes summarizer in Python has decided that the model should run only on US machines. He is unsure where that choice goes in his call, and his first idea is to mention it inside the user message.

The Claude API controls this with a request parameter, `inference_geo`. In the Python SDK it is a top-level argument of `client.messages.create`, next to `model` and `max_tokens`:

```python
client = anthropic.Anthropic()

response = client.messages.create(
    model="claude-opus-5-6",
    max_tokens=1024,
    inference_geo="us",
    messages=[
        {"role": "user", "content": "Summarize these meeting notes: ..."}
    ],
)
```

The value `"us"` means inference runs only in US-based infrastructure. The parameter is supported on Claude 4.6 and later models, which includes the `claude-opus-5-6` model used here. The `messages` list needs no change, since the geography is set beside it on the request.